Permission denied errors in the end-to-end tests of the Claude Agent SDK for Python call for two checks, according to the README in the `e2e-tests/` directory of anthropics/claude-agent-sdk-python. Tool names should follow the expected format, of which `mcp__calc__add` is an example. The MCP (Model Context Protocol) tools that a test needs should also be included in the parameter named `allowed_tools`.